**Telling your callers from outsiders with Google or GitHub Actions tokens**

A company address doesn't prove membership, since personal accounts can have one, so `email` is the wrong claim for a self-hosted Claude Managed Agents server to match when its identity provider serves many organizations under one issuer URL. What works is a claim with values exclusive to your callers, such as `repository_owner_id` on GitHub Actions, or `sub` on Google, where tokens carry no groups. Name it in the issuer entry's `groups_claim`, as in this Google setting:

```yaml
groups_claim: sub
```